AI Fluency for pK-12 Train the Trainer, the Claude Academy course that prepares educators to run AI fluency sessions for colleagues, carries a joint copyright notice. The copyright year is 2026, and the two holders are Anthropic and the American Federation of Teachers. The course is released under the CC BY-NC-SA 4.0 license.